The SSH agent's socket is blocked by default in Claude Code's Bash sandbox, the environment that Claude's shell commands run in when Bash sandboxing is on. Sandboxed Git commands that connect over SSH should therefore use a key file in place of the agent. On Claude Code v2.1.341 and later, most of `~/.ssh` is hidden by default, so that key file also has to be added to `sandbox.filesystem.allowRead` in `~/.claude/settings.json`, after which any sandboxed command can read it.